**My config generator always began the assistant turn with a line of YAML so the rest would match. What replaces that trick on newer Claude models?**

That trick is prefill, a partial assistant message for Claude to continue, and Claude 4.6 and later models and Claude Mythos Preview return a 400 error for it on the last assistant turn.

Start with the simplest replacement: describe the YAML structure in your prompt and ask Claude to conform to it. These newer models can reliably match complex schemas when told to, especially if your code retries a response that doesn't fit. The same advice covers prefills that forced JSON.

Claude Platform also has a feature built for this job. Structured outputs is designed specifically to make Claude's responses follow a schema that you provide.